UpdateMemory's optional `precondition` guards against overwriting a memory, a text document in a Claude Managed Agents (beta) memory store, whose content is not what the caller expects. It is an object of type `content_sha256` that holds the expected hash:

```
POST /v1/memory_stores/{memory_store_id}/memories/{memory_id}

{
  "content": "...",
  "precondition": {"type": "content_sha256", "content_sha256": "..."}
}
```

If the hash does not match, the API returns `409` with `memory_precondition_failed_error`. Among memory operations, only `update` accepts `precondition`.